Ask, execute, report back, continue: those four moves describe one tool call when the code lives in the application. Claude does the asking and the continuing, and the application does the two steps in between, since the model is unable to run that code. Whether the tool is user-defined or uses an Anthropic-published schema, the application has to keep these round trips going. The Claude API calls the cycle the agentic loop for client-executed tools.